**Reading a raw streamed response from Claude by eye**

When you look at the raw output of a Claude Messages API request sent with `"stream": true`, you see pairs of lines. Every server-sent event tells you two things: which kind of event it is, and the JSON payload that goes with it. The kind is written after the prefix `event:`, and the payload follows the prefix `data:`. Here are two such events from the end of a short reply:

```sse
event: content_block_stop
data: {"type": "content_block_stop", "index": 0}

event: message_stop
data: {"type": "message_stop"}
```